Because an organisation's traffic is reviewed against the use case it declared to the program, a team running protein binder design needs a declaration that matches its real work. Anthropic's anthropics/life-sciences repository offers a template for this, with bracketed parts for each organisation to fill in and the instruction "do not widen it to cover work you are not doing". The template's title is "computational design and in-silico screening of protein binders", and it is stored in the Binder Gauntlet guide as `binder-gauntlet/DECLARED-USE-CASE.md`.